# Worked example: a risk rating for Claude Approvals

A team using Claude Approvals (public beta, Team and Enterprise plans) wants its approval rules to respond to how risky a pull request is. It builds a custom classifier, which is a question about the change that a Claude model answers from a fixed list.

**The file.** A custom classifier is a folder, `.claude/classifiers/<name>/`, on the repository's default branch, with its definition in `def.yml`. The team names the folder `change_risk`:

```yaml
# .claude/classifiers/change_risk/def.yml
version: 1
description: "How risky is this change to ship?"
model: opus
prompt: |
  Rate how risky this change is to ship.
  high: it touches sign-in, billing or a data migration.
  medium: it changes behavior a user can see.
  low: anything else.
  When two ratings fit, pick the higher.
outputs:
  risk: { type: ordinal, values: [low, medium, high] }
```

**The keys.** `version` gives the format's version, `1`. `description` states in one line what the classifier asks. `model` selects the Claude model that answers, here an Opus model. `prompt` carries the question, including the meaning of each rating and the tie-break. `outputs` lists what the model picks from: one output, `risk`, with `values` ordered from least to most. The keys `inputs`, `tools`, and `budget` are also available, and this definition leaves them out.

**The name.** The folder supplies the classifier's name, and rules add the prefix `repo/`. In the policy file, `.claude/approvals.yml`, this classifier is therefore `repo/change_risk`.

**The condition.** A rule uses the rating by comparing it with a value:

```yaml
if: "repo/change_risk = low"
```

The condition is true when the model answered `low`, the rating that the prompt defines as "anything else". An answer of `medium` or `high` doesn't satisfy it.